**Allow self-hosted environments** is the organization setting that must be on before anyone can create a Claude Code self-hosted environment, which runs cloud sessions on infrastructure the organization operates. An Owner turns it on from the **Cloud environments** admin page at https://claude.ai/admin-settings/cloud-environments. Until that happens, the page doesn't show the **New** button used to create an environment. Self-hosted environments are in public beta on Team and Enterprise plans.